`advisor_20260301` is the tool type that enables the advisor tool on the Messages API. Adding a tool of this type, with the advisor model, to the request's `tools` lets the executor model (the top-level `model`) consult that advisor mid-generation. The tool takes `max_uses`, `max_tokens` and caching options. It is in beta and requires the beta header `advisor-tool-2026-03-01`.